Knowing the amount a team spends on Claude Enterprise does not tell an admin what came out of it; Analytics covers the amount only. To see the spend split by workstream and by type of output, an admin chooses a team, a date range and a set of products, and Claude examines a sample of transcripts to produce the breakdown, using list prices. The feature is called smart reports. It is meant for adoption and investment decisions rather than for judging how individuals perform.